A recipe assistant's costs have jumped, and its developer can see from the Claude API usage fields that prompt cache reads collapsed. Several things changed that week, including routing, instructions and tool code, so the question is which part of the request is at fault.

The usage fields show that the prefix broke but not where. Cache diagnostics, a server-side comparison of consecutive requests available on some platforms, answers that. The developer opts in by sending a `diagnostics` object on every request, with `previous_message_id: null` first and the prior response's `id` afterward.

From then on, later turns report `diagnostics.cache_miss_reason.type`. It names the area in which the two requests diverged, one of four: the model, the system prompt, the tools, or the message history. If it points to tools, the recipe team knows to inspect how its tool list is built.